When an older plant profile still carries a downtime cost per hour and the `## Plant rates` file gives one too, the morning-plant-pulse skill of Claude for Manufacturing uses the rates file. Time zone and day start come from a file with the `## Plant context` block; if none is supplied, both are assumed and recorded in `context.assumptions`. That file can be the `profile_path` from `plant_setup.py find`, while an older profile may be the memory file or a `plant-context.md` in the drop. These inputs reach `pulse_compute.py` through `--profile` and `--rates`:

```
[--profile <profile_path>] [--rates <rates_path>]
```